Creating, updating or deleting an event in Zoom Events, or calling the Event actions API, falls under the classic OAuth scopes `zoom_events_basic:write` and `zoom_events_basic:write:admin`. Listing events and getting a single event fall under the read side: viewing your own Zoom events is `zoom_events_basic:read`, and viewing all events information is `zoom_events_basic:read:admin`. These app permissions are catalogued in the classic scopes reference that ships with the Zoom plugin in Anthropic's `anthropics/knowledge-work-plugins` repository.